**If I allow `Bash(ls *)` in Claude Code, do I need a second rule for `ls` with no arguments?**

No. In a Claude Code Bash rule, a `*` at the end with a space before it also matches the bare command. `Bash(ls *)` covers `ls`, `Bash(npm run *)` covers `npm run`, and `Bash(git log *)` covers `git log`.

One condition applies: the trailing `*` must be the only wildcard in the rule. Once a second `*` appears, the bare form is no longer included. `Bash(* --help *)` has two wildcards, so it matches `npm --help x` but does not match `npm --help`.